`EnvironmentWorker`, the SDK environment worker in Python, TypeScript and Go, is the component that produces OpenTelemetry tool spans for a Claude Managed Agents self-hosted sandbox. It emits them in its own process; the API emits no tool spans for tools that your sandbox runs. Each work item gets one `anthropic.environment.work` span, and the tool spans are grouped under it. Emission requires a tracer provider registered in the worker process and a sandbox that can reach your tracing backend.